The Chief of Staff Agent is one of the Claude Agent SDK examples in Anthropic's claude-cookbooks GitHub repository, where it lives in the directory `claude_agent_sdk/chief_of_staff_agent`. A file in that directory, `flow_diagram.md`, describes its architecture with two diagrams written in Mermaid, a text format for diagrams. The first is a component graph declared with `graph TD`, under the title "Chief of Staff Agent Architecture". The second is declared with `sequenceDiagram` and appears under the heading "Expected Agent Communication Flow".